HTTP MCP servers, which a Claude Code plugin reaches through standard HTTP requests under the Model Context Protocol (MCP), have four use cases in the plugin-dev toolkit's server types reference: REST API backends, internal services, microservices and serverless functions. The same reference gives five best practices for them. Use HTTPS for all connections, store tokens in environment variables, implement retry logic for transient failures, handle rate limiting, and set appropriate timeouts.